Owen leads adoption of Claude at a mid-sized publisher, and he has been asking team leads by email which projects they run. He asked a colleague who writes PHP whether the list could come from an API instead.

For projects in the new projects experience, it can. Anthropic PHP SDK version 1.17.0, released on 2026-12-03, added an analytics list of projects in the new projects experience. It was a beta addition, so the colleague should look for it among the SDK's beta analytics and use version 1.17.0 or later.

The same release added one error code, `organization_url_fetch_disabled`. If the colleague's code branches on error codes, that name belongs in the list. It can be read with `getErrorCode()` on `APIStatusException`, a method added in version 1.5.0 (2026-11-04).